Before trusting a gauge above his Claude Code prompt, a skeptical site reliability engineer asks whether its token figure is measured or guessed. For the Token Weather mod in anthropics/claude-code-playground, the numbers are real, not estimated. Once each main-loop turn finishes, the mod calls `$.session.usage()` and reads the `context` part of the result, which has three fields:

- `tokens` is the input tokens the last response was answered over, with uncached, cache-written and cache-read tokens counted together.
- `window` is the context window of the model that the session uses.
- `percent` is `tokens` over `window`.

So the engineer should not read the token figure as uncached input alone. Cached input is included in it, and the percentage is that total divided by the size of the model's window.